Sanjay's Claude Code slash command takes a ticket number and a branch name typed after it. It behaved well when he supplied both, but his support-engineering teammates won't always be so careful.

Level 4, argument testing, covers this in `testing-strategies.md`, part of the command-development skill in the plugin-dev plugin of Anthropic's claude-plugins-official repository. Arguments are the values typed after the command name. The level tests that positional arguments (`$1`, `$2` and so on) work, that `$ARGUMENTS` captures all arguments, that missing arguments are handled gracefully, and that invalid arguments are detected.

For Sanjay, that means confirming the ticket number is substituted for `$1` and the branch name for `$2`, and that `$ARGUMENTS` holds everything typed if his command uses it. He then runs the command with a value left out and again with a bad value, checking how it responds each time.